Supporting Enterprise Managed Auth (auto-connect) in a Claude connector takes five steps from the developer:

1. Accept and validate identity assertions, which are signed JWTs presented by Claude, at the authorization server.
2. Let customer administrators register a trusted issuer.
3. Add express admin setup, which is recommended.
4. Test the implementation.
5. Declare support on the directory listing.

The feature is for organizations on Claude Team and Enterprise plans, and Anthropic marks only Verified listings as supporting it.